**`http_client=`, `Timeout`, `Limits` and transports after the breaking change**

`http_client=` lets Python code give the `anthropic` SDK a complete HTTP client, either a `Client` or an `AsyncClient`. From version 1.x, that client must be built from `httpx2`, the maintained fork of `httpx`; one from the old `httpx` package raises `TypeError` at construction. The same origin requirement covers the smaller objects passed into the SDK: `Timeout`, `Limits`, `HTTPTransport(...)`, `AsyncHTTPTransport` and `MockTransport`. This is a breaking change from 0.x.

```python
import httpx2
from anthropic import Anthropic

client = Anthropic(http_client=httpx2.Client())
```